Suppose a colleague swaps in a new secret for a credential in claude.ai, and a script that calls the beta Claude Tag API (for Claude Enterprise organizations) starts receiving `404` for that credential. Deletion isn't the only explanation, since replacing a secret this way assigns a new ID. To find the credential again, fetch the credential list of its Claude Tag Bundle and match on name and hosts.